# Annotated session: from approved profile to linked Bedrock project (EFS)

This walkthrough follows a platform operator who serves Claude through Amazon Bedrock and is partway through onboarding one end customer to Enterprise Frontier Safeguards (EFS). The customer's user profile, which identifies them to Anthropic, already exists.

**Confirm the approval.** With the Anthropic Python SDK:

```python
client = anthropic.Anthropic()
profile = client.user_profiles.retrieve(profile_id)
print(profile.programs)
```

The operator looks for `programs.efs.status` and continues only when it reads `active`. A teammate working in C# or Go would read `Programs.Efs.Status` instead.

**Create the project.** The data retention mode is `aws_review`:

```bash
aws bedrock create-project \
  --name example-co \
  --data-retention mode=aws_review \
  --region us-east-1
```

Two values from the response are saved: the project ID, as `PROJECT_ID`, and the project ARN. This project belongs to this customer only. Projects and user profiles are never handed on to another end customer.

**Request a token from AWS.**

```bash
aws bedrock start-trusted-access-program-project-application \
  --program-identifier anthropic-efs \
  --project-identifier "$PROJECT_ID" \
  --region us-east-1
```

The `applicationToken` in the response is new for this project and lasts about an hour. The operator stores it as `APPLICATION_TOKEN`.

**Hand the token to Anthropic.** The second half of the link is a POST to `/v1/user_profiles/{profile_id}/providers/aws/bedrock_workspaces`, with the beta header `anthropic-beta: user-profiles-bedrock-workspaces-2026-10-21`. Before sending, the operator checks four things:

1. The path carries the profile's ID.
2. `application_token` holds the token just issued.
3. `workspace_arn` is the project's ARN, copied exactly as AWS returned it, such as `arn:aws:bedrock:us-east-1:123456789012:project/proj_abc123def456`.
4. The credential belongs to an Organization Admin.